The new projects experience in claude.ai makes a project one ongoing conversation in which Claude coordinates related work, while a classic project bundles chats. Both kinds share the Admin API's project tag endpoints (beta, eligible Claude Enterprise organizations only), which read and set cost-reporting labels. This Python SDK call names a classic project:

```python
client = anthropic.Anthropic()

project_tags = client.beta.organization.apps.projects.tags.update(
    "claude_proj_01KGp4eZNug9ri4kE35RSppq",
    tags={"cost_code": "CC-4410"},
)
```

For a newer project, send its `chan_` ID in place of the `claude_proj_` ID. Excluded projects, such as those protected with trusted devices, return `404`.